**Q: I'm filling in the list of third-party dependencies for my iOS app. What license is the Claude provider for Apple's Foundation Models under, and who holds the copyright?**

Claude for Foundation Models is licensed under Apache 2.0, and its copyright notice reads "Copyright 2026 Anthropic PBC". This is the Swift package you import as `ClaudeForFoundationModels`, hosted in the anthropics/ClaudeForFoundationModels repository, which also carries the license text.

For your dependency list, the entry would be the package name `ClaudeForFoundationModels`, the license Apache 2.0, and the copyright holder Anthropic PBC with the year 2026. The package is a beta that targets the OS 27 betas, including iOS 27, and it is provided as is.